Two teams at a software agency each have a little money to speed up a Claude API product. The code-review bot has an eval, a test that scores its answers. The subtitle-polishing tool has none. Left to run unattended, `/claude-api latency-optimize` spends the two budgets differently.

For the code-review bot, it runs a measured search over latency changes, cut to fit the money. A small budget buys directions with rough sizes, and the report says so.

For the subtitle tool, the money goes to timing the changes most likely to matter, plus the cheapest quality check the project allows: old and new outputs side by side on a sample of real inputs. Every result there is labeled "quality not checked" and reported as a direction, since a win requires an eval showing that quality held.